**Allowing or blocking a local MCP server by how it starts**

An administrator who wants to allow or block a stdio MCP server in Claude Code can identify it by its launch command. The executable and every argument go together into one array, and Claude Code checks that array against the command and arguments the server is configured with. The key for this kind of entry is `serverCommand`, and it works in both the `allowedMcpServers` allowlist and the `deniedMcpServers` denylist.

```json
{
  "allowedMcpServers": [
    { "serverCommand": ["npx", "-y", "@modelcontextprotocol/server-filesystem", "."] }
  ]
}
```